**Q: Which version and beta headers for updating a Claude Tag Bundle credential?**

Anthropic's example request for Update Bundle Credential, the beta Claude API endpoint that changes a secret a Claude Tag Bundle holds for an outside service, sends this pair:

```
anthropic-version: 2026-10-21
anthropic-beta: experimental-claude-tag-2026-10-21
```

Both values carry the same date, `2026-10-21`. The beta value adds the prefix `experimental-claude-tag-`. The two headers are listed as optional for this endpoint, but the example includes both, so sending them matches the documented call. They go on a `POST` to `/v1/organizations/claude_tag/bundles/{bundle_id}/credentials/{credential_id}`, alongside the `Authorization` and `Content-Type` headers.